**Letting someone link while a Linked billing change is pending**

Someone who needs to connect to a Linked billing app (Claude Platform OAuth, beta) while a change to the live app awaits approval has to be a test user. The developer can add them, because the **Test users** list reappears, editable and holding the people it held before. Already linked organizations see no change to their cap setting, whether it exceeds $50 USD or is absent. Throughout this period, **Who can link** reads **Test users only**.